**Where do I get the Asana credentials that the Claude Code plugin asks for, and what do I have to configure on Asana's side?**

The credentials come from an OAuth app that you create yourself. Open the Asana developer console at `https://app.asana.com/0/my-apps` and create a new app. Under **OAuth**, add this Redirect URL exactly as written:

```
http://localhost:8080/callback
```

Then copy the app's **Client ID** and **Client Secret**. The Asana plugin needs both values when you add Asana's V2 MCP server to Claude Code with `claude mcp add`, because that server requires every user to supply their own pre-registered Asana OAuth app.